A grocery chain's deploy job reports "nothing changed" whenever a server error interrupts a switch of the store-inventory plugin to another build. One night, store managers received the new build even though the log said otherwise.

With the Claude Enterprise Plugins API, any `5xx` from `POST /v1/organizations/plugins/{plugin_id}` leaves the outcome open: the served version, the one members receive, might have changed. Repeating the request is safe, so the job should retry with backoff up to a limit it sets itself. Before giving up, it should fetch the plugin and report the actual state, as in this Python SDK call:

```python
import anthropic

client = anthropic.Anthropic()

plugin = client.organization.plugins.retrieve("plugin_01Hq3vX8kZcN2mB7pR4tY9wL")
print(f"served_version_id: {plugin.served_version_id}")
```

A `503` is usually temporary, for instance when a content scan result is unavailable. If it persists, choose another version or contact support.